A museum audio-guide company keeps a wiki checklist for rebuilding its Claude tour agent by hand, and two people who follow it rarely end up with the same setup. The curator of the codebase wants the definitions reviewed like any other code.

Version 1.30.0 of Claude Platform's `ant` CLI, released on September 3, 2026, added `ant apply` for this job. The command creates and updates agents, environments, skills, memory stores, and deployments from files in a repository. The team describes each resource in a file, runs the command, and approves the plan it prints. The command also writes a lockfile, `claude-lock.json`, which belongs in the repository:

```bash
ant apply
git add claude-lock.json
git commit -m "Add Claude lockfile"
```

With the lockfile committed, later runs on a laptop or in CI update the same resources instead of creating new ones.